The Twelve Data connector for Claude gives access to company fundamentals as well as market prices. Its Claude marketplace listing itemizes seven kinds of fundamentals: income statements, balance sheets, cash flow, earnings history, analyst ratings, insider transactions and key executives. Three of these are financial statements, and the others cover past earnings, analysts' views, insiders' trades and the people who lead the company.